**The bash tool and slow commands**

The bash tool is an Anthropic-schema client tool, and calls to tools of that kind can't be async in the Claude API. An application therefore can't answer a bash call with a running result and send the command's output later. An agent that runs slow commands through such a tool should be given a custom tool for them, since custom tool calls can be async. A definition for a slow test run:

```json
{
  "name": "run_tests",
  "description": "Run the test suite of one package. A run takes minutes.",
  "input_schema": {
    "type": "object",
    "properties": {"package": {"type": "string"}},
    "required": ["package"]
  }
}
```